The ID token in signing in with Claude (beta) is the signed token that an app receives once a user approves the login. It holds the approved details: an identifier for the user's account, plus the email address and name if the app requested them. The user's Claude credentials aren't part of it, and the app never receives them.